**The north star of a human-agent team**

A north star, as Claude Academy's course "Building effective human-agent teams" defines it, is an ambitious goal that is also measurable. The team writes it down and pins it in a place where the agent can read it. Responsibility is divided clearly: people set the north star, and agents help work towards it. Writing it is one step in the checklist for a team's first two weeks.